The `portfolio.yaml` register used by the `/ip-legal:portfolio` skill, in Anthropic's claude-for-legal repository, is organised into three top-level blocks. `metadata` describes the register itself, `custom_rules` holds manually captured jurisdictions that are not built in, and `assets` lists the IP assets.

```yaml
metadata:
  company: "[Company Name]"
  generated: "[date]"
  last_updated: "[date]"
  last_audit: "[date or null]"
  source_system: "[Anaqua / CPA Global / manual / none]"

custom_rules:   # non-built-in jurisdictions captured manually
  []

assets:
  - id: "TM-US-001"
```